A credential accompanies every Claude API request and tells the API who is calling, for example you or a service account (a named, non-person identity in your organization). For calling Claude, accounts and organizations in the Claude Console (`platform.claude.com`) can use CLI sign-in, Workload Identity Federation, App Attest or a Developer API key. Managing an organization, such as inviting members or reading usage, relies on Admin API keys and tokens.